`"ephemeral"` is the string that the Claude API expects as the `type` of the object that enables automatic prompt caching. The string is wrapped in an object, and that object is assigned to the request field `cache_control`. With this value at the top level of the request, the API caches the last cacheable block so that later requests repeating it pay less for the cached portion. In the TypeScript SDK the field is part of the `client.messages.create` arguments:

```typescript
const response = await client.messages.create({
  model: "claude-opus-5-6",
  max_tokens: 16000,
  cache_control: { type: "ephemeral" },
  system: largeDocumentText, // long reused context
  messages: [{ role: "user", content: "Summarize the key points" }],
});
```